**Architecture patterns and the single-agent system**

Anthropic's guide "Building effective AI agents" opens its chapter on common architecture patterns by arguing that a successful agent depends on the choice of models, technologies and architectural approach. A customer support agent that handles routine queries and a multi-domain research system that analyzes complex datasets need fundamentally different designs. Knowing the patterns lets a team fit technical complexity to business requirements and avoid over-engineering, which raises costs without returning proportional value.

Five design practices come before the patterns themselves: start simple and scale intelligently, choose the right model for the job, practice modular design, extend capabilities with Agent Skills, and build observable systems that explain themselves.

The first pattern is the single-agent system, in which one AI-powered agent loops continuously through perceiving its environment, deciding what to do next and acting toward a goal. An interaction typically runs in three steps:

1. A user gives the agent a task.
2. The agent forms a plan, carries out actions with the tools it has, observes what happened and adjusts its approach.
3. The cycle repeats until the task is done or a stopping condition, such as "pause here for human review," is reached.

Three core components make up such a system. An AI model is the reasoning engine, a prompt sets out the agent's role and capabilities, and a toolkit of integrations lets the agent interact with external systems and perform specific functions. Skills form an additional layer that supplies specialized domain knowledge, workflows and best practices beyond the model's base training. With them, the guide says, one agent can take on complex tasks that might otherwise need several specialized agents.